**Baseline checks before listing a connector for Claude**

Clear instructions for setting up and using the connector have to accompany any MCP server offered to Claude's Connectors Directory, and the server has to satisfy Anthropic's security standards. A connector that is local carries one more duty, which is to include privacy policies; leaving them out or incomplete leads to immediate rejection. These items belong to the fixed set of submission requirements for directory connectors.